**Q: We're retiring an internal MCP server. Who at our company can take its connector out of Claude for everybody, and where's the control?**

On Team and Enterprise plans, Owners and Primary Owners can remove a custom connector on the organization's behalf. On Enterprise plans, people with a custom role that includes Manage access to Libraries can do it too. Go to Organization settings > Connectors and locate the "Connectors" section. Open the three-dot menu on the connector's row and select the option that removes it for everyone. The wording varies, so look for a label such as "Remove from your organization" or "Remove from your team." Then follow the prompts to finish removing it.